**Which permission settings can leave a tool call waiting on my app in Claude Managed Agents? I'm deciding whether I need to write an approval handler at all.**

Two policies can put a call in your hands. The first is `always_ask`, under which a tool call needs your client's permission. The second is `auto`, where the server makes the decision but needs your permission when it reaches no determination. Choosing `auto` therefore doesn't remove the need for a handler, since an undecided call still waits for you. Your client answers by posting a `user.tool_confirmation` event with the call's `tool_use_id`. In a multiagent session, a subagent's request of this kind is cross-posted to the primary thread, the session-level event stream. Managed Agents is in beta and uses the `managed-agents-2026-04-01` header.